**No password form appears on a Linux laptop**

Dev, a freelance translator, runs the Linux beta of Claude Desktop. His colleague on a Mac gets a protected prompt for her password whenever Claude reaches an agency's login page, but he sees only the agency's page. He considers typing his password into the chat so that Claude can log in for him.

His colleague is seeing the secure sign-in form of the built-in browser, the browser panel where Claude visits sites beside the conversation. That form requires Claude Desktop on macOS or Windows, so Dev won't get it on Linux. Even on those two systems, some sites and some organizations don't have it.

Whenever the form is missing, the correct step is to sign in directly on the site in the built-in browser. Dev should not type the password into the chat.